A full listing of remote sessions from the Compliance API is read one page at a time, moving forward only. Pages hold up to 100 sessions unless the caller picks another cap between 1 and 500. Each response from `GET /v1/compliance/apps/sessions/remote` includes a token for the following page, and a null token marks the end. Clients should not interpret the token's contents, as the format can change unannounced. The token arrives as `next_page` and is returned in `page`, while the cap is `limit`.